**Q: Our Team plan admin just switched on Unified Claude. My colleagues still need to decide up front whether something is a chat or a Cowork task, right?**

No, that choice goes away. Unified Claude is the feature that combines chat and Claude Cowork in a single conversation, and once it is on for a Claude Team plan organization, members begin every conversation as a chat. They no longer choose between chat and Claude Cowork. If the request turns out to require running code or working with files, Claude continues that same conversation in the cloud and hands back the finished work. This applies only after the feature is on, which admins manage with "Chat and Cowork unified" in Organization settings > Capabilities.